**`--retire-at`**

The `--retire-at <epoch-seconds>` flag retires a Claude Code self-hosted runner at an absolute Unix timestamp given in seconds. The runner is the process that executes cloud sessions on your hosts, in public beta on Team and Enterprise plans, and the flag is meant for infrastructure that kills the runner at a known time. It is unset by default, and the variable form is `SELF_HOSTED_RUNNER_RETIRE_AT`. A value before 2001 or after the year 5138 is rejected by the flag and ignored by the environment variable.

```
--retire-at 1800000000
```